An error thrown while registering a tool in the TypeScript MCP server quickstart for Claude Managed Agents can mean that the tool's zod schema and its declared scope disagree, since registration throws on such a mismatch. That declaration matters because the check against `ALLOWED_AGENT_IDS` is run by it. The value in question is the scope passed in `src/tools.ts`: `"agent"`, `"session"` or `"listing"`.